After replacing a response that her team had written about a safety case, a developer on a SQL-writing assistant wonders how long the first draft sticks around in the company's S3 bucket. The answer is years.

In customer-owned storage for Enterprise Frontier Safeguards (EFS, in beta), the setup file's lifecycle rules expire Safety Case files other than summaries after 2,555 days, or about 7 years. Your team's responses fall in this group. Versioning is on for the bucket, and each earlier version is kept for 2,555 days too, with the count starting when it stops being the current version. Her first draft's clock therefore began when it was replaced. Safety Case summaries follow a different rule and expire after 28 days.